Before running a script that drafts museum audio-guide narration, Hiro wants to look at the settings behind a second saved sign-in on his machine. He created it weeks ago with the `ant` CLI, the command-line tool for the Claude API, and named it `other-ws`. His plan was to switch his whole terminal over to it, look around, and switch back.

The switch is unnecessary. The CLI calls a saved sign-in a profile, and `ant profile get` shows the state of whichever profile the `--profile` flag names:

```bash
ant profile get --profile other-ws
```

The flag matters: a command that doesn't name a profile uses the active profile, which is `default` until another one is made active. For the separate question of which credential source and workspace the CLI has selected, Hiro runs `ant auth status` and reads the rows marked `(active)`.